**`client.beta().compliance().review().notices()` in the Anthropic Rust SDK**

`client.beta().compliance().review().notices()` is the beta accessor for compliance review notices in the Anthropic Rust SDK (anthropic-sdk-rust). It has exactly one method, `list`, which accepts `NoticeListParams` and sends `GET /v1/compliance/review/notices`. Once awaited, the call returns `Page<BetaComplianceReviewNotice>`. Because `list` stands alone on this accessor, it provides no method for retrieving a single notice by ID.

```text
client.beta().compliance().review().notices().list(NoticeListParams)
    GET /v1/compliance/review/notices  -> Page<BetaComplianceReviewNotice>
```